**Prompt caching beyond the system prompt (Claude API, C#)**

Does caching apply only to text blocks in the system prompt? It does not. A C# application that sends tool definitions to Claude can set cache control on a tool, and an application can also set it on the request itself, outside any individual block. In the C# SDK the property name is identical in every location. For a tool it is `Tool.CacheControl`, for the request's top level it is `MessageCreateParams.CacheControl`, and on a system `TextBlockParam` it is again `CacheControl`.